**Urgency groups in the `/deadlines` report**

The report template of the `/deadlines` skill, part of the legal-clinic plugin for law school clinics in anthropics/claude-for-legal, sorts deadlines into five urgency groups:

1. Overdue, flagged for immediate attention, with a "Days overdue" column
2. Due today or in the next 3 days
3. Due in 4-7 days
4. Due in 8-14 days
5. Beyond 14 days

The last group shows only a count. Its details can be expanded by running the report with a longer horizon:

```
/deadlines --report --horizon=30
```